**Disjoint allow lists do not hide the tool from a subagent**

One might expect a subagent with zero reachable hosts to lose its web tool, but the Claude Managed Agents beta behaves differently. Take a multiagent session whose agent allows only `example.org` for `web_fetch`, while a listed agent allows only `example.net`. The two `allowed_domains` lists share nothing. The listed agent still has `web_fetch`, its tool description tells the model that no domain can be reached, and every call fails. The failure is a `url_not_allowed` error whose text includes `no domain is permitted`.